A crash and a hang leave different numbers in the Application log of Windows Event Viewer. If an Office app hung while Claude for M365 was in use, the entry to expect is Event 1002. If the app crashed, the admin can also learn which module faulted, because the crash entry names it, and that entry is Event 1000. For example, a 1002 from `EXCEL.EXE` near the reported time indicates that Excel hung.